**Q: I'm new to MCP. I understand that servers expose tools, but someone mentioned "prompts" as well. What are those?**

A Model Context Protocol (MCP) server can define prompts alongside its tools and resources. A prompt is a pre-written, high-quality set of instructions that the server's author prepared in advance. An MCP client, meaning the application connected to the server, can use one of these prompts instead of writing its own instructions from scratch.

Think of them as carefully crafted templates that give better results than what users might type on their own. A document server, for example, could define a prompt named `format` that takes a document ID and produces detailed instructions telling Claude how to rewrite that document in Markdown.